Release 2.0.0 is where four Anthropic tools begin using Claude API version `2026-10-21`:

- the Python `anthropic` package
- the Ruby `anthropic` gem
- the Go SDK, with module path `github.com/anthropics/anthropic-sdk-go/v2`
- the `ant` command-line interface (CLI)

The number does not carry over to the TypeScript, PHP, Java or C# SDKs, which adopt `2026-10-21` at other versions. SDK code that calls models numbered 4.6 or lower on Amazon Bedrock stays on the SDK version it has today.